**Q: I'm new to the ai-governance-legal plugin. When `/ai-inventory` checks whether an AI system is banned outright in the EU, what kinds of practices is it looking for?**

It compares the use case with its summaries of Article 5 of the EU AI Act, the article on prohibited practices. The skill labels them "Summaries, not definitive text" and tags them for verification against the current Act. The list includes:

- subliminal or deceptive techniques that materially distort behavior
- exploiting vulnerabilities (age, disability, socio-economic status) to materially distort behavior
- social scoring by public authorities that leads to detrimental treatment
- scraping facial images from the internet or CCTV for databases
- predictive policing based solely on personality traits

Three more entries cover real-time remote biometric ID, biometric categorization and emotion recognition.